# Questions and answers: managing a Claude Tag bundle from its own page

**I created a bundle in Claude Tag. Why does Claude have none of its access in Slack?**
A bundle has no effect until places are added to it. Four kinds of place exist: **Slack**, which means every connected workspace and channel, a single workspace, a single channel, and a group of channels matched by name. Places can be added from the bundle's page or from a workspace's or channel's page.

**Where on the bundle's page do I add a place?**
At `claude.ai/admin-settings/claude-tag`, go to the **Bundles** tab, open the bundle and look under **Where it applies**. **Slack** and workspaces are turned on with a switch. To add a channel, select **Add place**, choose the channel under **Where**, and select **Add**.

**Is there a final step?**
Yes. Select **Save changes** after turning on a switch or adding a channel.

**How do I stop the bundle applying to one of its places?**
Turn off the switch for that place under **Where it applies**. Workspaces and channels have a second option, **Remove from bundle**, in their row menu. Either way, finish by selecting **Save changes**.

**When do replies at the top level of a channel reflect what I saved?**
From the next channel message onward. At a channel's top level, outside any thread, Claude runs a single long-lived channel session. Once the configuration changes, Claude swaps that session out on the next message posted to the channel, and top-level replies pick up the new settings from that point.